Suppose your application has just run a test suite on behalf of a Claude Managed Agents session, and the agent needs to see the outcome. You wrap the output in a content block, put the block in a `content` array, and add the ID of the call being answered as `custom_tool_use_id`.

```typescript
await client.beta.sessions.events.send(session.id, {
  events: [{
    type: "user.custom_tool_result",
    custom_tool_use_id: "sevt_abc123",
    content: [{ type: "text", text: "All 42 tests passed." }],
  }],
});
```

This TypeScript call uses the beta method `client.beta.sessions.events.send`, and the event type that carries the output is `user.custom_tool_result`.